**New to this API, so bear with me. I listed our Claude Academy enrollments and only 20 came back, though far more people signed up. What does the response look like, and how do I get the rest?**

A 200 response from List Academy Enrollments (`GET /v1/organizations/academy/enrollments`, a beta Claude API endpoint for Claude Enterprise organizations only) is a JSON object with two top-level fields. `data` is the array of enrollment objects, and `next_page` is a token (a string or null) for fetching the following page.

You saw 20 because `limit` defaults to `20`; it accepts `1` to `1000`. To continue, pass the `next_page` value as the `page` query parameter:

```bash
curl "https://api.anthropic.com/v1/organizations/academy/enrollments?page=$NEXT_PAGE" \
    -H 'anthropic-version: 2026-10-21' \
    -H "Authorization: Bearer $ANTHROPIC_API_KEY"
```

The key must be an Admin API key with the `read:academy` scope.